Quantitative Analytics, Time Series and YieldBook are three of the nine domains of the LFA MCP Server, the server that gives the LSEG Financial Analytics Plugin access to LSEG financial data and analytics. Quantitative Analytics covers analyst estimates, company fundamentals, equity prices and macro data. Time Series covers historical pricing summaries. YieldBook covers fixed income reference data, cashflows, scenarios and risk analytics.